You want proof that last night's backup of self-hosted Claude Managed Agents loads, and your Docker Compose stack is still serving. Keep it running and change to its Compose directory. What you hope to see is the output `DROP DATABASE` and `CREATE DATABASE` with no error afterward. The command below produces it by making `${POSTGRES_DB}_restored` and filling it through `age` and `pg_restore` in the `postgres` container. Replace the two file names with your paths, and start no server on that database.

```bash
docker compose exec -T postgres sh -c 'psql -U "$POSTGRES_USER" -d postgres \
    -c "DROP DATABASE IF EXISTS ${POSTGRES_DB}_restored" -c "CREATE DATABASE ${POSTGRES_DB}_restored"' \
  && age -d -i cma-backup.agekey cma_server-<old-version>.dump.age \
  | docker compose exec -T postgres sh -c 'pg_restore -U "$POSTGRES_USER" -d "${POSTGRES_DB}_restored" --no-owner --exit-on-error'
```